Before adding sample inputs to an Anthropic-schema client tool (one declared by a date-versioned `type` in the Claude API), confirm that this kind of tool allows them, because support in that group is partial. A tool you define yourself, with a custom `input_schema`, has no such uncertainty. The tool reference's table of tool definition properties settles the question for each kind of tool, in its row for the field that carries the samples: `input_examples`.